**In my one sweep run, higher effort passed one more task and cost a few cents more on average. That settles it for the Claude API setting, right?**

A single run can't settle a gap that small. When each `output_config.effort` level has been run only once, a difference of a task or two in pass rate falls within noise, and so does a difference of cents in mean cost.

The remedy is repeat trials. You don't need to rerun the whole sweep, only the effort settings still in contention. Those extra runs bill tokens like any other request, so work out what they will cost and present that figure along with the proposal to run them.